The listed duration on a Claude Academy course, such as "4 hours", is an estimate meant to help learners plan their time. It isn't a requirement. Anthropic's learning site bases completion on working through the lessons and passing the quizzes, and time spent plays no part. Someone who finishes a 4-hour course in less time still earns the completion badge for it.